**`actor_types[]=user_actor` in per-user reporting**

`actor_types[]=user_actor` restricts results of the beta Usage and Cost Analytics API to identities that are users. Paired with grouping by actor, it recreates the one-row-per-user output of the legacy Claude Enterprise `user_usage_report` and `user_cost_report`:

```
group_by[]=actor&actor_types[]=user_actor
```

Dropping the filter widens the response. Rows for non-user identities appear, along with a row whose `actor` is `null`, which holds usage that is not attributed to anyone.